**Q: My classifier has done well in advisory mode. To make it count in Claude Approvals, I was going to make the relaxed requirement the default and tighten it when the classifier flags risk. Good plan?**

Reverse it. Keep the strict verdict on the rule itself, because the rule's own verdict applies when a classifier run gives no answer. With a lenient default, a run without an answer would leave the lenient requirement in force.

To make a rule depend on the answer, write the classifier's name in a condition: either the rule's own `if` or the `if` of an `override`. For example, move `repo/change_risk` out of `advisory` and into an override's `if` that relaxes the verdict. Claude Approvals is in public beta on Team and Enterprise plans.